`diff` on a `doc-code` block, in the html-plan plugin from Anthropic's claude-plugins-community repository, presents a change to code that exists. It is used together with `file="path"`, and the block's text is pasted unified-diff lines. The gutter is numbered by `start="N"` or by a hunk header:

```
@@ -a,b +c,d @@
```

The skill allows one file per block and says never to cut lines out of the middle of a hunk. Because a diff is a proposal already, its title needs no "sketch" label, unlike pasted code that does not exist yet.